**Q: Early in a long chat I added an instruction through a system-role message, and it stopped applying right after I swapped in a compaction summary. Is that a bug?**

That is expected with Claude API on-demand compaction (beta `compact-2026-09-04`). Text instructions in `role: "system"` messages that sat inside the summarized messages stop applying at adoption, the first request that carries the `compaction` block in place of those messages.

The same goes for `tool_addition` and `tool_removal` blocks, which add or withdraw tools mid-conversation, when they were in the summarized range. One exception covers tools only: if the block carries a `tool_changes` field, the tool changes carry over. Text instructions have no such exception, so re-declare the ones you still need.